**The marketplace root in Claude Code**

The marketplace root is the directory that contains `.claude-plugin/`, and every relative `source` path in a Claude Code `marketplace.json` plugin entry is written from it. For a marketplace in `my-marketplace/` with a plugin at `my-marketplace/plugins/my-first-plugin`, the entry uses the value below. Although `marketplace.json` is saved inside `.claude-plugin/`, the path doesn't begin there, so don't add `..` to leave that folder.

```json
"source": "./plugins/my-first-plugin"
```